**What a well-defined MCP tool contains in Python**

A good tool has a name that describes its action, a description of what it does, typed and described parameters, and handling for edge cases. In Python the types come from type hints, and the parameter descriptions come from `Field`, imported from pydantic:

```python
from pydantic import Field

doc_id: str = Field(description="Id of the document to read")
```

An edge case might be a document ID that does not exist. These are the key practices for defining tools with the MCP Python SDK, whose `@mcp.tool` decorator builds the schema from the signature.